What Claude can see or change in Mitratech TeamConnect is limited by the TeamConnect permissions of the person using it. The reason is that the person signs in with their own TeamConnect account. This arrangement is described in the Claude marketplace listing for Mitratech Legal, the plugin that links Claude to TeamConnect matters, invoices, approvals and records.